Before a line of production code was written, a founder used to need one of three things: a technical co-founder, a contract dev shop, or enough runway to hire engineers. Anthropic says a plain-language description of the product is now the starting point, with AI directed to generate, test, debug and refactor a production-grade codebase as fast and at the same scale as a full engineering team. "The founder's playbook: Building an AI-native startup" calls this agentic coding and likens it to "the engineer who's always available, never blocked."